Spend limits in the Claude Console, found at `platform.claude.com/spending/spend-limits`, serves two purposes for an organization using the Claude API. It shows the organization's monthly spend cap, meaning the maximum it can spend on the API each calendar month. It is also where the organization sets a spend limit of its own, which cannot exceed the current tier's cap.